Lena, a product designer, is tidying up her team's Slack channel setup. A teammate once gave Claude some extra know-how that nobody uses now, and she would like to drop it and add something more useful.

In Claude Tag, that know-how comes as plugins, which are bundles of skills that teach Claude to use a tool or follow a process. Lena opens the channel's Configure page on claude.ai, goes to the **Tools and access** tab, and finds the **Plugins** card, which lists the plugins available to Claude in the channel. Members can add plugins there unless an admin has restricted editing to admins.

The card sorts plugins into two groups. Those under **Added by members** can be removed by members, so her teammate's old plugin can go. Those under **Added by your admin** can't be removed by members.